An esports tournament organizer wants to publish the Terraform code for its match-scheduling agent without the company's account identifier typed into the files. The pipeline should supply the value at run time.

On the Claude API, the Anthropic Terraform provider (in beta) requires `organization_id`, and only the provider block can set it. A declared Terraform variable lets the value come from outside:

```hcl
variable "organization_id" {
  type = string
}

provider "anthropic" {
  organization_id = var.organization_id
}
```

The pipeline then sets the `TF_VAR_organization_id` environment variable, which fills the variable that the block references. The value is the UUID on the Claude Console's Organization settings page, also shown by `ant auth status` after a login. This applies to the Claude API: the argument is refused on Claude Platform on AWS and on Claude Models on Google Cloud (Anthropic managed), and it is left out on Amazon Bedrock.